The `ppt-template` slash command, from the financial-analysis plugin in Anthropic's anthropics/financial-services repository, relies on a separate skill named ppt-template-creator. Step 2 of the command tells Claude to load that skill's full instructions with:

```
skill: "ppt-template-creator"
```

Claude is then told to follow the workflow set out in ppt-template-creator, which means analyzing the user's PowerPoint template and generating a new skill from it. Two skills are therefore involved: ppt-template-creator, which is loaded, and the PPT template skill, which is produced.